# How to propose deprecating an MCP feature

Deprecating a feature of the Model Context Protocol (MCP) specification requires a Specification Enhancement Proposal (SEP). Any contributor can propose one, with a sponsor. SEP-2577 is a worked example to read first.

**Step 1: Establish the grounds.** A proposal can rest on any of four criteria:

- Another feature has superseded it and covers the same use cases.
- It carries a security, privacy, or interoperability risk that cannot be mitigated in place.
- Ecosystem telemetry or SDK maintainer consensus shows negligible adoption relative to its maintenance cost.
- The Core Maintainers consider deprecation appropriate for any other reason.

**Step 2: Write the four required parts.** Name the feature and link to its specification prose and, where applicable, its definition in `schema.ts`. Argue the rationale against the criteria. Describe the migration path, or say explicitly that none is required. Specify the minimum deprecation window, which is the number of months the feature must stay Deprecated.

**Step 3: Check any replacement.** When the migration path points to a replacement feature, that feature must be Active in the revision in which the deprecation takes effect. You do not need to wait for an earlier revision to ship it, because both can land together.

**Step 4: Edit the draft after acceptance.** As the author, you make these changes in the SEP's pull request:

- Tag the feature's `schema.ts` entry with a `@deprecated` JSDoc tag that references the SEP and the revision in which the deprecation takes effect.
- Put a notice with the same information in the prose.
- Add an entry under "Deprecated" in that revision's `changelog.mdx`.
- List the feature in the deprecated registry.

Your sponsor verifies these edits before setting `final`.